Signing in with Claude is a beta feature that Anthropic announced in the Claude changelog on December 16, 2026. It lets a user sign up for a supported plugin, or sign in to one, with their Claude account. The result is that a plugin can be added without creating a separate login for it. The feature applies to plugins that support it, and at the time of the announcement it was in beta.